**A customer's words taken as your command**

Your application passes a customer's note to the agent and states that the customer wrote it. Stating the origin is recommended and makes trouble less likely, yet some risk remains. The note enters a Claude Managed Agents (beta) session in a `user.message` event, which is one way for outside text to reach the agent. Even with its origin stated, the text can be treated as your own instruction by the `auto` permission policy.